The unified HIPAA configuration on Claude Enterprise plans brings chat under the Business Associate Agreement (BAA) when HIPAA is enabled, including voice, web search, and Research, provided the BAA was accepted after December 2, 2025. Classic projects are covered when used in chat. Among artifacts, only legacy artifacts created in a chat are covered; new artifacts aren't. File creation and code execution are covered when an Owner has them on, but network access and external websites fall outside the coverage.